Daniel wants to show his manager how much better Claude does with his database-migration plugin than without it, but his results table has no "without" figures to compare against.

In Claude Code's `claude plugin eval` (v2.1.269 or later), the `W/OUT` column holds scores from runs without the plugin. When the summary lacks that column, or a case fails with "ablation requested but no plugin resolved", the usual cause is that no plugin was found for the case. Daniel adds this to the case, giving the path from the case directory to the plugin directory:

```yaml
plugins: ["../.."]
```

One exception is worth checking first. If every case resumes a transcript through `context.history_file`, the missing `W/OUT` column is expected, because such cases run one arm by default rather than both a with-plugin and a without-plugin arm.